**The `session.thread_status_*` events**

`session.thread_status_*` is a family of four Managed Agents events (beta, Claude API) that report the state of a session thread:

- `session.thread_status_running`: the thread began executing.
- `session.thread_status_idle`: the thread yielded and awaits input.
- `session.thread_status_terminated`: the thread terminated and will accept no further input.
- `session.thread_status_rescheduled`: the thread hit a transient error and is retrying automatically.

All four include `agent_name`, the name of the agent the thread runs, and `session_thread_id`, the thread's public `sthr_` ID.

```json
{
  "type": "session.thread_status_running",
  "agent_name": "<agent name>",
  "session_thread_id": "sthr_..."
}
```